The `description` field of `ticket-analyzer`, the example agent in the create-cowork-plugin skill of Anthropic's knowledge-work-plugins repository, embeds two `<example>` blocks showing when the agent should be used. Each has a `Context:` line, a `user:` message, an `assistant:` reply and a `<commentary>` explaining why the agent fits. The first block:

```markdown
<example>
Context: User is preparing for sprint planning
user: "Help me triage these new tickets"
assistant: "I'll use the ticket-analyzer agent to review and categorize the tickets."
<commentary>
Ticket triage requires systematic analysis across multiple dimensions, making the agent appropriate.
</commentary>
</example>
```

The second block's commentary calls backlog prioritization a multi-step autonomous task.